Writing a handover checklist for a ferry operator's timetable assistant, a platform engineer wants to list what the admin must have ready before giving Claude the company's AWS KMS key.

The list is short, and it's the same for Claude Platform and Claude Enterprise. Both register a customer-managed encryption key (CMEK) through an **Add key** dialog:

1. Type a **Display name**.
2. Choose **AWS KMS** as the provider.
3. Click **Continue**. Claude Enterprise first asks you to tick a box confirming you've read the CMEK documentation.
4. Compare the **Organization ID for the key policy** with your key policy.
5. Paste the ARN into **KMS key ARN** and click **Add**.

The checklist should flag step 5 for Claude Enterprise: adding the key there can't be undone, and the key can't be removed or replaced.